**What does the LSEG plugin for Claude actually do?**

The LSEG plugin, listed in the Claude plugin marketplace, brings LSEG's market data and analytics into Claude so that financial professionals can use them directly, without leaving Claude. Its listing names five headline tasks: pricing bonds, analyzing yield curves, evaluating FX carry trades, valuing options and building macro dashboards. Each of these draws on LSEG financial data and analytics. The plugin is designed for people who already hold active LSEG data entitlements.